`anthropic.Anthropic()` is how several Python samples in the Claude Platform 101 course create their client. To run such a sample on Claude in Amazon Bedrock, replace three things: the import, the client line and the model ID, which starts with `anthropic.`, as in `anthropic.claude-sonnet-5` for Claude Sonnet 5. Some samples use features that Claude in Amazon Bedrock does not support. The replacement import and client line are:

```python
from anthropic import AnthropicBedrockMantle

client = AnthropicBedrockMantle(aws_region="us-east-1")
```